**Create Skill Version and List Skill Versions**

Create Skill Version and List Skill Versions belong to the version-level part of the Claude platform's Skills API. They share the path `/v1/skills/{skill_id}/versions`, where `{skill_id}` identifies the skill concerned. Create Skill Version is called with **POST**, and List Skill Versions is called with **GET**, so the method alone selects the operation.

```
POST /v1/skills/{skill_id}/versions    Create Skill Version
GET  /v1/skills/{skill_id}/versions    List Skill Versions
```